A code execution run that ends with an error during a search-heavy Claude API request may have run out of searches. With dynamic filtering, Claude calls web search from code, and calling it more often than the `max_uses` cap permits ends that run with an error. The same overage looks different for direct searches, which do not go through code: the `web_search_tool_result` block comes back as an error whose code is `max_uses_exceeded`.